To keep entries uniform, a developer at an aerospace parts supplier writes a function that puts a hostname in front of every repository name, producing `github.com/acme/cad-tools` alongside entries for the company's own GitHub Enterprise server.

The repository lists of a Bundle in the Claude Tag API (beta, Claude Enterprise organizations only) don't work that way. The forms `host/owner/repo` and `host/owner/*` are the GitHub Enterprise versions of `owner/repo` (one repository) and `owner/*` (every repository that the GitHub App reaches in that organization). In them, `host` is never `github.com`, so github.com entries take no prefix:

```json
{ "repositories": ["acme/cad-tools", "ghe.example.com/acme/flight-sim"] }
```

Host-prefixed entries go only in the write access list, `repositories`. The read-only list, `read_only_repositories`, doesn't take them. The function should add a host only for GitHub Enterprise repositories.